# Origin pinning and availability of a Claude Desktop bootstrap server

A bootstrap server is an HTTPS endpoint that an organization hosts to return each Claude Desktop user's configuration as JSON. Devices find it through the `bootstrapUrl` key. Two properties matter in its design: how far a response can redirect inference traffic, and what happens when the endpoint is down.

**Origin pinning.** In device-code mode and request-headers mode, where `bootstrapOidc` is not set, four keys must share the origin of `bootstrapUrl`: `inferenceGatewayBaseUrl`, `inferenceVertexBaseUrl`, `inferenceBedrockBaseUrl`, and `inferenceFoundryBaseUrl`. The app ignores any of them that names another origin. No other key is pinned. A response can still select the inference provider, the account that receives requests, and MCP servers on other hosts, so the server needs protection in every mode.

Supplying `bootstrapOidc`, the key for a separate identity provider, disables pinning. The bootstrap server and the gateway are then independent hosts under your control, and the response may name any HTTPS host. The integrity of the bootstrap server is the only control left on where inference traffic goes.

**Availability.** Responses are per-user and carry credentials, so response caching must not be relied on for availability. Run the endpoint on multiple replicas or in multiple regions behind a load balancer. Where the configuration data lives in a database, a read replica of that store improves availability without caching any response.

The app doesn't keep the full response on the device as a fallback. It holds the response in memory and doesn't save it for the next launch, although files written for crash reporting can hold values from it. When the server becomes unreachable while Claude Desktop is running, the app keeps that in-memory response and retries, and active users are not disrupted until they relaunch.